Windows devices, older app versions, and credential helper scripts can all require firewall entries beyond what Claude Desktop on third-party (3P) exports. Windows has certificate checks, earlier versions use Sentry hosts and earlier update hosts and ports, and a helper needs whatever hosts its script contacts. Other possible additions come from optional features, in-app AWS sign-in, AWS profiles on IAM Identity Center, the Enterprise Admin Console, and security updates for the virtual machine of tasks. Where any of these applies, append its hosts to the allowlist exported from **Egress** in the in-app configuration window.